A university lecturer is supervising a student who must add video meetings to a simulation built in Unreal Engine. The student has found a folder of documents and asks which to open first.

The `zoom-meeting-sdk-unreal` skill, part of the partner-built Zoom plugin in Anthropic's knowledge-work-plugins repository, answers with a numbered "Start Here" list for the Zoom Meeting SDK:

```text
1. unreal.md
2. concepts/lifecycle-workflow.md
3. concepts/architecture.md
4. examples/join-start-pattern.md
5. scenarios/high-level-scenarios.md
6. references/unreal-reference-map.md
7. references/environment-variables.md
8. references/versioning-and-compatibility.md
9. troubleshooting/common-issues.md
```

The student begins at `unreal.md`, then reads the two concept files on lifecycle workflow and architecture before reaching the join/start pattern example. High-level scenarios follow. Three reference files come next, covering the Unreal reference map, environment variables, and versioning and compatibility. Common troubleshooting issues close the sequence.